Peak season starts Friday for a wedding-planning concierge, and a history-editing bug will not be fixed in time. The engineer wants a switch that keeps conversations alive without it quietly becoming permanent.

On the Claude API, preserved thinking offers `prefix_mismatch_behavior: "drop_block"` under `thinking.block_binding`, which drops `thinking` blocks whose earlier conversation changed. It has three proper uses: measuring, a recorded stopgap while a change is being fixed, and a planned drop such as after your own summary. Leaving it on to hide a change the code keeps making is not one of them.

For this stopgap, run evals on the concierge's own workload before relying on it, and write the decision down. Count the responses in each session whose `input_transformations` has a `prefix_binding_mismatch` entry (that field needs the `thinking-binding-controls-2026-08-01` beta). Then fix the edit.